A team adds a tool to its agent and wants to see whether the results beat the previous setup before committing to it. In Claude Managed Agents (beta), both setups exist as versions of one persisted agent, so some sessions can run on the earlier version and others on the newer one. If the newer one regresses, the team rolls back. This depends on agent versioning, and none of it works when `agents.create()` makes a new agent for every run.